**Workspace spend limit**

A workspace spend limit is the backstop behind every cost lever on Claude Platform, covering both the free wins (such as prompt caching) and the tradeoffs (such as model choice and effort). For agent loops in which a few runs are very costly, set it together with a Claude Managed Agents session budget. The amount of a Managed Agents budget is given in cents, so "500" means $5.